A logistics team is writing a job that asks Claude to build a weekly shipping workbook. One engineer develops it on her laptop. The same code later runs in the team's CI pipeline and on a server tied to the company's identity provider. She had assumed a single login method would serve everywhere.

The recommended way to authenticate to the Claude API depends on where the code runs. For local development, signing in with the `ant` CLI, Anthropic's command-line tool, is recommended:

```bash
ant auth login
```

This command opens a browser, and afterward the SDK and the CLI use the credentials automatically unless `ANTHROPIC_API_KEY` is set.

For code that runs in CI or on a server with an identity provider, the team should set up Workload Identity Federation instead. The laptop therefore gets the CLI sign-in, and the pipeline and server get Workload Identity Federation.